**Seeing usage and estimated spend in Claude for Government**

To compare how much each organization, member, product, or model is using, and what the estimated spend is for each, a Claude for Government tenant administrator needs a view across the tenant. If the figures are wanted outside the portal, they can be downloaded in CSV format. Both the view and the download are on the Analytics page of the tenant admin portal.